`getYTDComparison()` in the partner-built Zoom plugin's minutes-calculation guide (anthropics/knowledge-work-plugins) sets year-to-date Video SDK participant-minutes, the sum of participants' session durations, against the same period of the previous year, January through the current month. It reports the difference as a year-over-year percentage. If the prior-year total is zero, the function returns `'N/A (no prior year data)'`. Here `currentYTD` holds the current year-to-date result and `lastYearResults` last year's monthly results.

```javascript
const lastYearTotal = lastYearResults.reduce(
  (sum, m) => sum + m.totalParticipantMinutes, 0
);

const yearOverYearChange = lastYearTotal > 0
  ? ((currentYTD.ytdTotals.totalParticipantMinutes - lastYearTotal) / lastYearTotal * 100)
  : null;
```